**Every single request produces a `connection from a non-loopback address` warning from the proxy. Docker Compose, Claude Enterprise MCP tunnel. Did I break the networking?**

Probably not. On a Docker Compose install of an MCP tunnel, the proxy logs that warning once for each request, so the volume alone tells you nothing.

The field to read is `peer_addr` in the log line. Compare it with the address of the `tunnel-client` container. When they match, the warning is expected. That is the only case in which it counts as expected, so a different address deserves a closer look.

Don't carry this habit over to Helm, where the warning means something other than the pod's own tunnel client connected to the proxy.